**Can everything in the hotel pricing agent run in the background?**

A hotel group's pricing agent runs a slow in-house demand forecast, uses tools that run on the server side, reaches a booking system through MCP, and lets Claude call tools from code. After making the forecast non-blocking, the developer wants the same treatment for the rest.

Async tools on the Claude Messages API cover the in-house forecast only. Server tools, the MCP connector and programmatic tool calling are supported with limits: they can be part of a request that uses async tools, but their own calls can't be async.

Two more items in the design are also supported with limits: message threads and server-side fallback. On a message thread, for example, a request that sends a late result (one delivered in a later message) can return a 404 error with the code `thread_not_found`, and the app recovers by replaying the conversation in a new create request.